**Q: I have a big client call tomorrow and honestly can't remember where our last few emails left off. Can Claude catch me up?**

Yes. For important calls, Claude in Chrome can summarize your recent correspondence with the meeting's contacts. Claude in Chrome is the browser extension that reads web pages on your behalf, so keep Gmail open in a tab and stay logged in. The summary surfaces what has been discussed and what might come up on the call. A request for a meeting with a company called Acme could read:

```
For the Acme meeting, can you summarize the last few email threads I've had with them? I want to know what's been discussed recently and what they might bring up.
```